**Walkthrough: what breaks when a federation rule gains a second workspace**

A federation rule in Workload Identity Federation (WIF) decides which identity provider JWTs can be exchanged for Anthropic tokens. Suppose a rule enabled for one workspace has been accepting this body at `POST /v1/oauth/token`:

```json
{
  "grant_type": "urn:ietf:params:oauth:grant-type:jwt-bearer",
  "assertion": "<JWT>",
  "federation_rule_id": "fdrl_...",
  "organization_id": "<organization UUID>"
}
```

An administrator enables the rule for another workspace, and the unchanged request now gets `401 authentication_error` with the message `Authentication failed`. That text gives no hint by design. Every denied assertion receives the identical message, whichever check failed, because a more specific error would let a caller probe how rules are configured.

The explanation is in the Claude Console, on the authentication history page (`https://platform.claude.com/keys/workload-identity?tab=history`), which records a deny reason on each attempt's entry. This entry reads `workspace_id_required`: the rule spans several workspaces and the request named none. A rule enabled for all workspaces behaves the same way. Had the `sub` claim failed the rule's `subject_prefix`, the entry would read `match_subject_prefix` instead.

The repair depends on the caller:

- **Raw request:** add `"workspace_id": "wrkspc_..."` to the body.
- **Anthropic SDK:** set `ANTHROPIC_WORKSPACE_ID` to the `wrkspc_...` ID.
- **`ant` CLI:** put `workspace_id` in a federation profile and set `ANTHROPIC_PROFILE` to that profile's name.

If the developer sends `"workspace_id": "staging"`, the status changes to `400 invalid_request_error`, in the standard API error shape. The field accepts only a well-formed `wrkspc_...` ID or the deprecated literal `default`. A malformed `federation_rule_id` or a missing required field also yields a `400`.